Adaptive thinking is the thinking mode in which a Claude model decides how much to think, steered by the effort parameter. Claude Sonnet 4.6 supports it. The alternative, extended thinking, is the manual `budget_tokens` mode found on earlier models, and it is deprecated on Claude Sonnet 4.6, whose thinking support is listed as "Adaptive (extended deprecated)".